**Q: We maintain an old Java 1.8 service built with Maven and a newer Gradle project on Java 21. Will the Java LSP (Eclipse JDT.LS) plugin for Claude Code handle both?**

Both projects fall inside the supported range. The plugin, which connects the Eclipse JDT Language Server to Claude Code, supports Java versions 1.8 through 24. It works with three project configurations: Maven, Gradle, and standalone Java projects. One number should be kept separate from that range: the plugin's own requirements call for Java 17+ (JDK) plus the `jdtls` binary. So 1.8 through 24 is the span of supported Java versions, while 17+ is the JDK you need to have installed.